**Q: A colleague told me that with Claude API organization invites, you can get `email_domain_not_allowed` even when the allowed-domain list has nothing on it. Is that true?**

A: Your colleague is right. In the Claude API's organization Invites resource, `email_domain_not_allowed` is an HTTP 400 error that applies when the organization restricts invites to an allowed list of email domains and one of two things holds: the list is empty, or it does not include the domain of the email address. So when the restriction is in place, an empty list produces the error just as a missing domain does. The accompanying `details` object is `EmailDomainNotAllowedErrorDetails`, which carries `error_code: "email_domain_not_allowed"`.